Two friends run a small record label and release cassettes in short runs on Big Cartel. They want help with more than one thing: the page for each release, a discount for a launch weekend, a signup form, and some way to tell whether any of it earned money.

The listing for BigCartel Sales & CRO Skills - Automations.app, a Claude marketplace plugin, names areas that match this list. According to the listing, the plugin helps improve product pages, mobile navigation, shipping clarity, checkout, limited drops, discounts, launch pages and opt-in signup flows. For the label, a short cassette run is a limited drop, and the launch weekend involves discounts and launch pages. On the question of results, the listing says the plugin measures orders and profit with "small-shop-friendly scorecards."